`finalize_log.txt` is required by the `sim_finalize` prompt of the Clinical Trial Forecast skill (anthropics/life-sciences). It records what Claude computed, from which records, and any discrepancy with `results.json`. Headline numbers must show none, and if the re-run differs beyond Monte Carlo error Claude is to stop and report it in `issues`. Claude finishes by returning JSON with `status`, `pts_overall` (the overall probability of success, which must equal `results.json` to 3 decimals), `mc_se`, `n_sims`, `files`, `summary` (at most 200 words) and `issues`.